Sofia is migrating her company's Claude Desktop settings service to a new hostname. Her plan was to have the old service tell every laptop the new address, but the laptops keep calling the old one. The service is a bootstrap server, the HTTPS endpoint that returns each user's configuration, and it cannot change keys labeled **MDM only**. Claude Desktop reads those from the device and ignores them in a response. They include `bootstrapUrl`, `bootstrapOidc`, `bootstrapHeaders`, `bootstrapHeadersHelper`, `bootstrapEnabled`, and `trustBootstrapDelivery`. These keys tell the app which server to use, how to sign in to it, and whether to trust it, which is why the server has no say over them. Sofia has to change `bootstrapUrl` on the devices, for example through an updated MDM (device management) profile.